**Prerequisites of the claude-quickstarts Vercel demo**

The Vercel self-hosted sandbox demo in Anthropic's claude-quickstarts repository needs four tools and one form of authentication. The tools are Node 20+, the Vercel CLI, the `ant` CLI at version 2.0 or later, and `jq`. For authentication, either run `ant auth login` once or export `ANTHROPIC_API_KEY` in the shell. The Vercel CLI installs through npm:

```sh
npm i -g vercel
```